**Hey, Go dev here, loving the Claude tool runner so far. My deploy tool needs a yes/no check first. Where in the iteration do I hook that in?**

Put it in the tool's handler rather than in the iteration. Some Claude SDKs let you take over from the loop: you inspect the pending call and send the assistant message and a `tool_result` for every call yourself. The Go tool runner (beta) has no take-over. `AppendMessages` may look like one, but it doesn't take over the turn and won't keep your deploy function from running.

Have the handler do the check and return a "user declined" result when the answer is no. If a person gives that answer, a manual agentic loop is the recommended design.